Diego maintains a webinar archiving tool on Windows. He has written the class that handles incoming frames and he knows which attendee is presenting, yet he still needs the piece that turns the flow of screen images on and later turns it off.

That piece is the renderer. In the Zoom Meeting SDK for Windows, `createRenderer()` produces an `IZoomSDKRenderer`. The screen share capture example in the partner-built Zoom plugin, part of Anthropic's knowledge-work-plugins repository, creates it after `StartRawRecording()` succeeds and passes in the delegate, the object that receives the frames:

```cpp
IZoomSDKRenderer* g_shareRenderer = nullptr;
SDKError err = createRenderer(&g_shareRenderer, g_shareDelegate);
if (err != SDKERR_SUCCESS) {
    std::cerr << "Failed to create renderer: " << err << std::endl;
    return;
}
```

Diego then calls `subscribe(userId, RAW_DATA_TYPE_SHARE)` on the renderer to receive that user's share frames. Calling `unSubscribe()` on it stops them.